**Reference: what each connected tool adds to claude-tag-oncall**

The README of claude-tag-oncall, the Slack oncall plugin for @Claude in anthropics/claude-tag-plugins, lists eight kinds of tool that the plugin works best with. The list below follows its order, which is roughly by priority.

1. **Code host (GitHub, GitLab).** It provides recent merges and deploys for the question "what changed just before onset", links a fix to the actual change, and allows a draft PR when the fix is code.
2. **Metrics / monitoring (Datadog, Grafana, CloudWatch, New Relic).** Live monitor state and thresholds replace stale alert text. A signal can be split by service, region or version, and the series behind every chart and the deploy and event overlays become available.
3. **Error tracking (Sentry).** This shows new issues first seen in the window, top regressions per service, and stack traces for following one failing request.
4. **Paging / incidents (PagerDuty, Opsgenie, incident.io).** These tools tell who is oncall and the exact shift window, whether an alert is a repeat, and how past occurrences resolved. They also supply page counts and ack/resolve times for the handoff.
5. **Tickets (Jira, Linear).** Tickets opened from incident threads, with their status, let "Open items" link to something that tracks them.
6. **Runbooks / docs (Notion, Confluence, Google Drive).** The team's own first checks and mitigation steps replace generic ones.
7. **Feature flags (LaunchDarkly or similar).** Flag flips near onset become visible, along with the fastest-to-undo mitigation when one lines up.
8. **Status page.** It shows what customers have already been told, and upstream vendor status for "is it us or them".